Residents ask a city's recycling app which bin takes pizza boxes or light bulbs. The developer already looks up the matching sorting rules, numbers them [1], [2] and [3] in the prompt, asks for bracketed references, and scrapes them out with a regular expression.

On the Claude API, passages from your own retrieval can be sent as `search_result` blocks. Each block holds the passage together with its origin and title, and with citations enabled the cited text is returned in a field of the response's text blocks. The API accepts these blocks in two places: a user message or a tool result. This app searches before it calls Claude Opus 5.6 (`"claude-opus-5-6"`), so a user message fits. With the Anthropic Go SDK:

```go
msg := anthropic.NewUserMessage(
    anthropic.ContentBlockParamUnion{OfSearchResult: &anthropic.SearchResultBlockParam{
        Source:    "https://recycling.example.com/paper",
        Title:     "Paper and cardboard",
        Content:   []anthropic.TextBlockParam{{Text: "Greasy pizza boxes go in the compost bin."}},
        Citations: anthropic.CitationsConfigParam{Enabled: anthropic.Bool(true)},
    }},
    anthropic.NewTextBlock("Where do pizza boxes go?"),
)
```

The app then reads `Citations` on each `TextBlock` in the response.